A team can reach Anthropic's financial modeling agent through Cowork, as an installed plugin, or through `POST /v1/agents`, as a Claude Managed Agent, and both routes draw on one shared source. In the anthropics/financial-services repository, the Cowork form is the `model-builder` plugin, while the Managed Agent form is the Model Builder cookbook found at `managed-agent-cookbooks/model-builder`.